**Q: I have a few thousand product descriptions to run through Claude. Do I have to call the Messages API once per item, or can I send them together?**

You can send them together with the Message Batches API. Its Create a Message Batch endpoint, `POST /v1/messages/batches`, takes a batch of Message creation requests so that multiple Messages API requests are processed at once. Each product description becomes one request inside the batch.

No separate start step is needed, because a Message Batch begins processing immediately after it is created. Plan for the completion time, though: a batch can take up to 24 hours to finish, so make sure your job can wait that long for its results.